Every message from his accountant matters to Dele, who owns a bakery, whatever it says. He asks whether a rule for those emails has to run each one through a model.

It does not. In Anthropic's email-agent demo, a listener is a TypeScript file that handles email events, and the listener-creator skill names three cases where simple filtering is used instead of AI (`context.callAgent()`): checking an exact sender or recipient, basic pattern matching on email fields such as "from specific domain", and identity-based triggers such as all emails from one person.

Dele's rule depends only on who sent the message, so a sender check like the skill's own example is enough, with the accountant's address substituted:

```typescript
if (!email.from.includes("example@email.com")) return;
```

The skill's default remains AI unless the filter is purely identity-based, as this one is.